Research, due diligence and client conversations are the three activities that Capital Group says its client-ready articles and charts can inform. Those articles and charts reach Claude through the Capital Group plugin, which is listed in the Claude Marketplace and which requires the user to have a Capital Group Capital Ideas Pro account.